**Q: A coworker told me Opus 4.7 on its lowest thinking setting is about as good at computer use as Sonnet 4.6 going all out. That sounded exaggerated. Is it true?**

It matches what Anthropic reported on May 13, 2026, in "Best practices for computer and browser use with Claude." Effort is the setting that controls how deeply the model thinks, with low at the bottom and max at the top. In Anthropic's testing, Claude Opus 4.7 on low effort scored similarly to Claude Sonnet 4.6 on max, and it used about one tenth of the tokens per task.

Anthropic also found that on the OSWorld Verified benchmark, Opus 4.7 outperformed all Claude 4.6 family models at equivalent token usage and effort settings.